Findings from a review of Claude model names in the anthropics/claude-cookbooks repository are delivered as a pull request comment. The GitHub CLI call for posting them is:

```bash
gh pr comment $PR_NUMBER --body "your findings"
```

The feedback on any issues has to be clear and actionable. Both requirements are placed on Claude by the `model-check` command, which marks the posting step as **IMPORTANT**.